**I'm new to this. When I list review cases on the Claude API, do I get back a bare JSON array I can loop over?**

Not quite. A 200 response from List Review Cases (`GET /v1/compliance/review/cases`, beta compliance API) is a JSON object with two top-level fields. `data` holds the array of review case objects for that page, and `next_page` holds the pagination cursor.

Loop over `data`, then look at `next_page`. If it is a string, send it as the `page` query parameter to get more results, keeping the same filters and sort order, because a cursor works only with those of the request that returned it. It is null on the last page. A page can be short or even empty while `next_page` is still set, so don't stop on an empty `data`.